`DELETE /v1/compliance/apps/projects/{project_id}` is the Delete project endpoint of Anthropic's Compliance API. Its job is to delete one Claude project for compliance purposes, and the project to remove is named by the `project_id` segment at the end of the path. The call has a precondition: the project must have no chats attached to it. When chats are still attached, the endpoint does not delete the project and answers with a 409 instead.